Storage selection for Enterprise Frontier Safeguards (EFS, beta) on Claude Models on Google Cloud (Anthropic managed) covers two Claude Console settings. Select your bucket under **Sealed Safety Data storage**, then select that same bucket under **Safety Case and Transcript storage**. With no bucket in the second setting, the save fails. After a bucket has been saved there, the setting can't be cleared for as long as the workspace is on EFS.